**Three background calls, possibly three recoveries**

Consider an agent with three async tool calls finishing at different times on a Claude Messages API message thread (beta, `message-threads-2026-08-12`). The first result fails with 404 `thread_not_found`, so the agent rebuilds the conversation in a new thread and the result goes through. The second and third can fail in just the same way. Expiry may remove the rebuilt thread before they arrive, or it may be one of the threads that returns the error for each later result. Code that recovers only once isn't enough here. The rebuilding step, resending the full conversation in a create request, is the replay.